Mei, a backend developer at a sales-coaching startup, is sketching on a whiteboard what her bot does from the moment a Zoom call begins until live transcripts start arriving. She needs the order of operations right.

For RTMS, the bot-based real-time media pattern, the Zoom plugin's guide "Retrieve Meeting Details and Subscribe to Events" gives four runtime steps:

1. Call `GET /meetings/{meetingId}` to get the meeting details.
2. Wait for the `meeting.rtms_started` webhook.
3. Connect to the RTMS WebSocket and subscribe to media such as audio, video, transcript and chat.
4. Receive real-time audio chunks, video frames and transcripts, plus events such as participant joined or left and speaking status.

Step 2 has to precede step 3, since the webhook supplies the `rtmsSessionID` that the connection uses. The `zoom-rest-api` skill covers step 1 and the `rtms` skill covers the WebSocket connection.